**Q: Multi-agent examples in Anthropic's agents cookbook: any?**

Two notebooks in the Building Effective Agents Cookbook carry multi-agent topics in their titles. The first is Async Multi-Agent Orchestration, stored as `async_multi_agent_orchestration.ipynb`. The second is Multi-Agent Teams Under Latency Pressure and Budgets, stored as `latency_multi_agent.ipynb`. Both are Jupyter notebooks in the `patterns/agents` directory of the `anthropics/claude-cookbooks` repository on GitHub, and the cookbook's README links them under "Getting Started" together with its other detailed examples, such as `basic_workflows.ipynb` and `orchestrator_workers.ipynb`.